**The check to run before picking up a ticket**

An action item taken from a recorded call can carry the wrong owner or the wrong date. The time to catch that is before work on the ticket begins: compare each action item with what the transcript says, then post any fix as a reply in the thread. This review step applies to the tickets that Claude Tag files from transcripts posted in a project channel.